"We checked that at launch, I think," says the developer of a parking-garage app's help assistant when a teammate asks whether people can push it off topic. Since then the team has rewritten the system prompt twice and added file uploads. Nobody wrote down what was tried or what happened.

The assistant is meant to be non-promptable on Claude Platform, which requires limits that the product enforces, and testing the limit is one of the guardrails that keep them working. Testing means deliberately trying to break the limit. It happens before launch and again whenever the model, the prompt or a feature changes. Both prompt rewrites and the upload feature called for a fresh round, as would a move to another Claude model. The results should be recorded each time, so the team adds a break-it session and a written results log to its release checklist.